Saved sessions in a comic-scripting tool pass through a shared message schema that fills every unused field with null. Reopening a condensed session on `claude-opus-5-6` fails with a 400: `messages.0.content.0.compaction.citations: Extra inputs are not permitted`.

The tool relies on on-demand compaction, a Claude API beta (header `compact-2026-09-04`) that returns a signed `compaction` block holding the summary. This validation error means the block came back with fields the API never returned, such as `citations: null`. It has to be sent exactly as returned. In Python, use `client.beta.messages`. Code that calls `client.messages` and serializes blocks itself should use `to_dict()` or `model_dump(exclude_none=True)`, because a plain `model_dump()` adds `citations: null` and `text: null`.

Reloading has a second trap. A request carrying more than one `compaction` block also returns a 400, so a session compacted twice sends only the newest block.